A policy analyst at an insurer with members in Ohio and Arizona asks whether Medicare has one rule for a procedure that holds in both states. The documents that work this way are National Coverage Determinations, or NCDs. They are national-level Medicare policies that apply uniformly across all states, so an NCD on the procedure would be the same for both groups of members.

The CMS Coverage MCP connector searches them with `cms_search_ncds`, according to the Healthcare MCP Tool Reference in Anthropic's Prior Authorization Review Skill, found in the `anthropics/healthcare` GitHub repository. The analyst uses that tool to look for the procedure among national policies. NCDs differ from Local Coverage Determinations (LCDs), which are regional policies by Medicare Administrative Contractors and have a separate search tool, `cms_search_lcds`.